An inspector, an operator, or a person receiving a customer complaint by email may each be the one who discovers that something failed to meet its requirement. Whoever found it writes the formal record of that failure. Claude for Manufacturing, a plugin from Anthropic, calls this record the nonconformance report, abbreviated NCR, and gives that definition in its `ncr-writeup` skill.